Replacing manual processes and relying less on SaaS tools are the results that one small European software company gets by automating its own product, operations and marketing workflows. The same company drafts feature-launch emails and pushes code for review using AI. It is Agemo, and the tool it uses to build those internal automations is its own platform, CodeWords.